Wanting the best odds of an answer, the maker of a historical-fiction research tool pastes every candidate model into the backup chain, five in all, one of them twice. Requests to `claude-mythos-5-1` start failing with 400 `invalid_request_error` responses.

The chain is the `fallbacks` list of server-side fallback, a Claude API beta (header `server-side-fallback-2026-07-01`) that retries a refused request on another model. The list has two limits. It holds at most three entries, and a longer one returns:

```text
fallbacks: List should have at most 3 items after validation, not {count}
```

Also, no two entries may resolve to the same model:

```text
`fallbacks[{index}].model` '{entry}' duplicates an earlier entry in the fallback chain.
```

The developer removes one of the duplicates and trims the list to three or fewer entries, each resolving to a different permitted model.